A training manager who codes on the side wants a script that schedules a one-hour session, shows who is on the company's Zoom account, and gathers January's recorded sessions.

The partner-built Zoom plugin for Claude (anthropics/knowledge-work-plugins) has a TypeScript example covering all three tasks with Zoom Rivet, Zoom's official API client library. Here `zoom` is a client created with `new Zoom({ accountId, clientId, clientSecret })` after importing from `@zoom/rivet`:

```typescript
// Create a meeting
const meeting = await zoom.meetings.create({
  userId: 'me',
  body: {
    topic: 'My Meeting',
    type: 2,
    duration: 60,
  },
});

// List users
const users = await zoom.users.list();

// Get recordings
const recordings = await zoom.cloudRecordings.list({
  userId: 'me',
  from: '2024-01-01',
  to: '2024-01-31',
});
```

The meeting's topic, type and duration go inside `body`. The user listing takes no arguments in the example. Recordings are requested for a range given as `from` and `to` date strings.